**Our OAuth access tokens are short-lived. When one runs out, what does Claude do with my connector?**

Claude refreshes it. For an MCP (Model Context Protocol) server that uses OAuth 2.0, Claude's client refreshes access tokens when they expire. Your side carries an obligation too: the token endpoint of your OAuth setup has to meet Claude's requirements for token refresh, which Anthropic's "Token refresh" guidance lays out. Check your endpoint against those requirements instead of relying only on the generic MCP specification, because Claude's OAuth client differs from that specification in a few places.